**Why an MCP connection may be unauthenticated**

An unauthenticated MCP connection is what a Claude Managed Agents session gets when none of its credentials match the server. If more than one vault could supply a match, the first one is used. A wrong credential key cannot be edited in place, so the developer archives that credential and recreates it. No two credentials in the same vault may share a key, and 20 is the maximum number per vault. These rules govern vaults, the feature for registering third-party credentials.